**Keeping Windows values in the base entry during a rollout**

While some devices still run an older Claude Desktop on 3P, the Windows values of a `managedMcpServers` entry should be written directly in the entry. Older releases read only the entry's base values and disregard `platformOverrides`, the object with `win32`, `darwin` and `linux` replacements. A second hazard affects local (`stdio`) servers: if the entry lacks its own `command`, older releases and some later ones drop it. This guidance holds until every device has been updated.